"One item, one row" is a rule in the `/pre-meeting` skill of Anthropic's Claude for Financial Advisors plugin. It applies when an action item from the meeting-intelligence tool (for example Zocks) and a CRM task describe the same underlying thing. Claude is told to merge the two into a single line of the prep document and to use the CRM's status for it. The item is never listed twice just because it showed up unresolved in the meeting-intelligence tool and resolved in the CRM.